# Questions and answers: context and output in a Managed Agents specialist team

These answers concern the multiagent coordinator pattern in Claude Managed Agents (beta `managed-agents-2026-04-01`), in which one coordinator agent delegates to specialist subagents. The examples come from the Claude Cookbook recipe "Multiagent: coordinate a specialist team" (May 3, 2026), which uses the Anthropic Python SDK.

**Was a team of agents necessary to write the recipe's sales proposal?**
No. One agent equipped with all the tools could have produced it. The work is divided among three specialists in order to scope tools per role, to isolate context, and to let the coordinator control the sequence.

**What does context isolation mean in practice?**
A subagent runs in its own context, so the files and pages that it reads accumulate there. The coordinator gets the subagent's report, which appears in the session log as an `agent.thread_message_received` event. This makes a subagent the place to send a high-volume reading job.

**How can I see the shape of the coordinator's Markdown document without printing all of it?**
Find the `agent.tool_use` event whose `name` is `write` and whose `input["file_path"]` ends with `proposal.md`, using `client.beta.sessions.events.list`. Store its `input["content"]` in a variable called `proposal`, then keep only the lines that begin with `#`:

```python
for line in proposal.splitlines():
    if line.startswith("#"):
        print(line)
```

The output is the list of headings, which shows the section structure.

**And if I want the whole text?**
Print `proposal` itself, since the variable holds the full document.